registry-sync is the scheduled agent of the Legal Builder Hub plugin in Anthropic's claude-for-legal GitHub repository. It monitors the watched registries, meaning the GitHub registries of community legal skills that the hub follows, and looks for skills that are new or have been updated. It then posts notifications according to the user's update preferences. Its default cadence is weekly, and it runs on that schedule rather than waiting for the user to invoke it.